**An unchanged `tools` array can still hide a tool edit**

"You can now call X", sent as an appended message, tells the model about a new capability while leaving already-sent content intact. Removals are announced the same way, and the system prompt stays frozen. On Claude Mythos 5.1, Sonnet 5.5+ and other preserved thinking models, the Claude API validates thinking blocks against the `system` text recorded in their signatures, so updating a list of tool names there invalidates earlier reasoning. The integrations that need this pattern are those naming their callable tools in the prompt behind one generic dispatcher tool.